"Claude on Google Cloud: Monitoring and Securing Agents at Scale," a webinar from Anthropic and Google Cloud, is organized around two questions that security and IT teams face. The first is how to enforce what an agent is allowed to do. The second is how to trace and audit what the agent actually did. Its description says these questions arise because autonomous agents can now take actions across systems, make decisions without manual human review, and operate at scale.